The Claude Cookbook's latency optimization notebook and the `/claude-api latency-optimize` command have a concern in common: output quality must hold up while latency comes down. The notebook, "latency optimization on the Claude API", checks that quality stays above a threshold as it applies techniques. The command, which belongs to the Claude API skill and runs in Claude Code, tests changes that shorten the wait without lowering output quality.